`not_found_error`, returned with HTTP status 404, is the Messages API's answer on the Claude API to a request that names a retired Claude model. Retired is the lifecycle state in which Anthropic no longer makes a model available for use, so the call fails instead of producing a response. A request for `claude-3-haiku-20240307`, retired on April 20, 2026, is one example. The preceding state, Deprecated, behaves differently: a deprecated model is still functional until its retirement date arrives.